**Keeping a vault secret out of request bodies**

A key placed in a request body is more exposed than one in a header, because agents often assemble bodies from content they have read. Claude Managed Agents (beta) can therefore restrict where a vault's environment variable credential swaps its placeholder for the real secret. Confirm beforehand that the target service looks for the key in a header, since a service that looks in the body would get only the placeholder and turn the request down. Once that is confirmed, set the credential's `injection_location` (`injectionLocation` in Java and PHP, `InjectionLocation` in C# and Go) to `{"header": true, "body": false}`.